Installing `anthropic[aiohttp]` is only the first half of running async Claude API calls over aiohttp. The Anthropic Python SDK's async client defaults to httpx2, so the code also has to select the other backend. It does so by creating a `DefaultAioHttpClient` and passing it to `AsyncAnthropic` as `http_client`, here inside an `async with` block.

```python
from anthropic import AsyncAnthropic, DefaultAioHttpClient

async def main():
    async with AsyncAnthropic(http_client=DefaultAioHttpClient()) as client:
        ...
```